A freelance consultant documenting a charity's Slack configuration reads the workspace identifier attached to a setting's origin and expects Slack's familiar code beginning with `T`. The documented format begins differently, and she needs to label the column in her report correctly.

In the `anthropic_beta_claude_tag_slack_workspace` data source of the Anthropic Terraform provider, now in public beta, `sources` names the settings level each value comes from. `sources.model.slack_workspace` and `sources.reply_mode.slack_workspace` each hold a read-only String, `slack_workspace_id`, which is the workspace's identifier and starts with `slws_`. That is the same prefix as the data source's own `id`.

The name can mislead, because `find_one_by.slack_workspace_id` takes Slack's identifier for a workspace, as in `slack.workspace_id`, not its `id`. She labels `sources.model.slack_workspace.slack_workspace_id` and `sources.reply_mode.slack_workspace.slack_workspace_id` as `slws_` identifiers and keeps Slack's own identifier in a separate column.